The Activity Feed records chat tag changes for Claude Enterprise organizations as `claude_chat_tags_updated`. Read this Compliance API activity to follow tag edits, because a tag change might leave the chat's `updated_at` untouched and slip past an export that syncs on that field. The activity has two limits. It lists only the IDs (prefix `tkey_`) of the tag keys that changed, never key text or values. It also isn't recorded when the chat moves into or out of a project.